# Briefing: Where People Stay in Control in Anthropic's Government Use Cases

**Summary.** Four of the use cases that Anthropic presents for Claude in government name a person or team who keeps the decision. This briefing sets out what Claude does in each and where the human checkpoint falls.

**Legacy modernization.** For agencies with decades-old benefit, tax, and case systems, Anthropic offers Claude Code to work through backlogs such as COBOL. It reads the old systems, writes down unrecorded logic, produces tests, and shifts modules into modern languages. *Checkpoint:* agency engineers set the architecture and sign off on every merge.

**Cybersecurity.** Claude scans mission codebases for exploitable flaws, orders the findings by risk, and suggests fixes. *Checkpoint:* the agency's security team approves each patch.

**Resident services.** A plain-language assistant takes questions about food assistance, health coverage, and housing support around the clock. *Checkpoint:* eligibility decisions and incomplete cases go to a caseworker.

**Government software.** Builders add agentic features on Claude to products their organizations already use. These features check applications against local code, draft decisions, and log every step for audit. *Checkpoint:* a person reviews before anything goes to the applicant.

**A related view about California.** An unnamed testimonial on Anthropic's Claude for government page speaks of using Anthropic technology responsibly, transparently, and in service of people. It says: "AI should not replace the human work of government; it should help our workers move faster, solve problems more effectively, and deliver better results for Californians."